Looking for a dedicated package to control Anthropic-hosted agents turns up nothing, because the ordinary `anthropic` Python package already does the job. Agents are defined under `client.beta.agents`, sessions are started under `client.beta.sessions`, and events are sent and streamed under `client.beta.sessions.events`, all on the SDK's beta surface. These calls drive the hosted REST API called Claude Managed Agents, which has no SDK of its own. The MongoDB Atlas cookbook installs the package this way in a notebook:

```python
%pip install -q "anthropic>=2.0.0"
```